When a single upstream event matches several subscriptions that point at one webhook receiver, that receiver needs to keep every subscription's delivery while still ignoring retries. Labelling all those messages with the event's own identifier would break this, since retry filtering would keep the first message and lose the rest without warning. The Model Context Protocol (MCP) Events extension (SEP-3415, created 2026-10-05) therefore uses two identifiers. The application-level `eventId` names the upstream event, and the transport-level `webhook-id` names each delivered message.